Is intercepting Claude requests in the SDK a beta feature? That depends on which API the requests target. Calls to the Messages API get the status Available, for all models, on each supported platform, from the Claude API to Amazon Bedrock and Microsoft Foundry. Calls to Managed Agents get the status Beta, also for all models, on the Claude API, Claude Platform on AWS and Claude Models on Google Cloud (Anthropic managed). The feature in both cases is Anthropic SDK middleware, which runs your code before a request is sent and after the response is received.